HTTP `400` without an `error_code`, returned to a channel removal in the Claude Tag API (beta, Claude Enterprise only), means that nothing was removed, for one of two reasons:

* The Slack channel is a group direct message. Skip it.
* The channel has certain settings that an organization owner manages in claude.ai, such as a restricted runner pool. Ask an organization owner to remove the channel in claude.ai.

Both reasons hold for every organization, and it doesn't matter whether Claude is on or off in the channel.